**Refusals that follow a tool result**

If an agent built on Claude Fable 5.1 receives `stop_reason: "refusal"` during harmless work, check what its tools place in the model's context. Encoded payloads are one possible cause: tools whose results contain base64 data can lead the safety classifiers to block a request by mistake. For this trigger, base64 in tool output, Anthropic recommends taking the offending tools out of the agent's setup.